A freelancer runs an overnight code-review agent written in Go. In the morning the conversation is still at full length, although his program asked once for it to be summarized. He had assumed a failed attempt would be repeated.

The Anthropic Go SDK's tool runner treats two outcomes of `CompactBeforeNextTurn()` differently. That method schedules compaction, the replacement of the history with a summary, under the `compact-2026-09-04` beta.

If the API returns no summary, the runner prints a warning to stderr and keeps the history as it is. If the compaction request itself fails, the error is returned to the caller and the compaction is not retried. A program that carries on after such an error has to schedule it anew:

```go
runner.CompactBeforeNextTurn(anthropic.BetaCompactionConfigUnionParam{})
```

His stderr output and logged errors show which case occurred.